AI Fluency for students, on Claude Academy, covers the foundational AI Fluency concepts only lightly. Participants who want a deeper understanding should complete a different course, AI Fluency: Framework & Foundations, before they begin this student-focused curriculum rather than relying on it alone for the foundations.